**Q: I'm new to this. We're coding our own Databricks App in React and I have no idea how to design the screens. Does the Databricks plugin for Claude help with that part?**

Yes, that is the job of the `databricks-app-design` skill. It is for designing the UX (user experience) of data screens in custom-code Databricks Apps built with AppKit/React. The screen types it names are KPI/overview pages, reports, charts, tables, and Genie/chat data assistants. The designs are mapped to concrete AppKit components, which ties each one to parts that exist in AppKit. Its stated scope is custom-code apps. Databricks AI/BI dashboards have their own skill in the same plugin, `databricks-aibi-dashboards`.